Students on a pharmacology study platform occasionally get a declined answer, so the Rust developer wrote a loop that detects it and resends the question to a second model.

Server-side refusal fallbacks, a beta feature of the Claude API, move that job to the server. They matter in the Rust SDK (the `anthropic` crate, in beta) because it has no refusal fallback middleware. The request needs the beta name `server-side-fallback-2026-07-01`, the `fallbacks` setter and the beta module's `MessageCreateParams`:

```rust
use anthropic::types::beta::messages::{BetaFallbacksParam, BetaMessageParam, MessageCreateParams};

let params = MessageCreateParams::new(
    "claude-opus-5-6",
    [BetaMessageParam::user("Quiz me on beta blockers")],
    16000,
)
.add_beta("server-side-fallback-2026-07-01")
.fallbacks(BetaFallbacksParam::Default);
let message = client.beta().messages().create(params).await?;
```

On a platform without server-side fallbacks, the developer keeps retrying on the fallback model by hand. Thinking and tool calls before a `fallback` block came from the refusing model and are removed before `tool_uses()` or `add_message()`; the `fallback` block stays.